`prewarm()` is an alpha function in the TypeScript Agent SDK (`@anthropic-ai/claude-agent-sdk`, v0.3.282 or later). It starts a Claude Code process as a spare before the session's folder is known. Call it on application boot. When the user starts a session, call `claim()` on the spare with the prompt and the working directory, then iterate the returned query with `for await`.

```typescript
import { prewarm } from "@anthropic-ai/claude-agent-sdk";

const spare = await prewarm({ options: { maxTurns: 3 } });

const claimedQuery = spare.claim({
  prompt: "What files are here?",
  options: { cwd: "/path/to/project" },
});

for await (const message of claimedQuery) {
  console.log(message);
}
```